A legal ops analyst added a messaging integration to his settings file last week and wants to know whether it really works. The `cold-start-interview` skill in the `legal-builder-hub` plugin (anthropics/claude-for-legal) separates two states. A connector listed in `.mcp.json` is *available*. One that actually responds is *connected*. The skill warns that confusing them destroys trust.

It tells Claude to report ✓ only after a simple MCP tool call, such as a list or search, succeeds, and never on configuration alone. When no test is possible, the mark is ⚪ with a one-line how-to. Findings take this form:

```
✓ [Integration] — connected (tested)
⚪ [Integration] — configured but not verified. Open your MCP settings to confirm.
✗ [Integration] — not found. [Feature] will fall back to [manual alternative]. [How to connect.]
```

After adding or removing a connector, he can repeat only this check with `--check-integrations`.